After moving her Claude Code containers to a stricter runtime, a build engineer notices something uneven. Number-crunching jobs finish as fast as before, while a job that opens and closes thousands of small files crawls. She had switched to gVisor, which isolates containers by intercepting system calls in userspace, and its overhead depends on the workload.

CPU-bound computation sees about 0% overhead, because no system calls are intercepted. Simple syscalls run about 2× slower. File I/O intensive work can be up to 10-200× slower when it has heavy open/close patterns, which matches her slow job.

Whether to keep gVisor depends on what the agents handle. For multi-tenant environments, or when Claude Code or an Agent SDK application processes untrusted content, the additional isolation is often worth the overhead.